For control over which tool calls execute when a stopped turn continues on an Anthropic Python SDK message thread (beta), complete the turn using `send()`, then reply to its calls in `thread.messages` by hand. Resuming through a tool runner removes that choice. The runner executes the turn's earlier calls, which don't appear in the yielded message, and a `break` doesn't prevent it. Only calls held in an earlier same-thread runner's `deferred_tool_calls`, at the time you left its loop early, are exempt.